**Q: When should I reach for the deploy-checklist skill in Anthropic's Engineering plugin?**

The skill's description, in Anthropic's knowledge-work-plugins repository, names four situations. The first is when you are about to ship a release. The second is when the change you are deploying involves database migrations or feature flags. The third is when you want to verify CI (continuous integration) status and approvals before going to production. The fourth is when you want to document rollback triggers, the conditions under which you would undo the deploy, ahead of time. In any of these cases you run `/deploy-checklist` with the service or release name to get a pre-deployment verification checklist.